**A 403 when listing Claude Tag Bundles**

HTTP status 403 alone does not tell apart the method-specific failures of a request for an organization's Claude Tag Bundles, because four error codes share it. They are `organization_level_scoped_api_key_required`, `compliance_configuration_restricted`, `claude_tag_writes_not_enabled` and `api_key_scope_missing`, and the one that applies is given in `error.details.error_code` in the response body. Together they form the specific error list of List Bundles, the Claude API's beta endpoint `GET /v1/organizations/claude_tag/bundles`.